**Comparing three Hebbia capabilities: analysis, work product, and deployment**

Hebbia, a Claude-powered AI platform for financial services, lists several capabilities on the Claude Marketplace. Three of them address different needs: answering questions, drafting deliverables, and getting a firm's people to adopt AI.

| Capability | What it does | What the firm gets |
|---|---|---|
| Research, diligence, and analysis | It extracts, analyzes, and runs multi-step agents across thousands of documents and sources at once. | The firm gets a clear, sourced answer. |
| Work product | It generates drafts that follow the team's format and use its prior work. | The firm gets first drafts of pitches, memos, models, reports, and decks. |
| Deployment | Hebbia's AI Strategy team helps roll out AI and manage the change. | The stated aim is that people use it and it sticks. |

The first two capabilities differ in their output. A team doing company and market research, deal diligence, or deep analysis uses the first and receives an answer with sources. A team that must produce a pitch, a model, or a deck uses the second and receives a first draft shaped by its own format and earlier work.

Deployment differs from both because it is described as help from a team at Hebbia. That group, the AI Strategy team, works with the customer firm on rollout and change management.

Hebbia itself is available through the Claude Marketplace. If an organization already has an Anthropic commitment, it can apply that commitment to buying Hebbia.